**No extra text while answering a paused script**

A developer may want to add a comment such as "now summarize this" next to a tool's output. The Claude API's programmatic tool calling feature does not permit that in the user message that delivers results to waiting code. The feature has a supported model such as `claude-opus-5-6` call your tools from a script run by the code execution tool (version `code_execution_20260120` onward). While such calls are pending, the reply that carries their results must consist solely of `tool_result` blocks, each pointing to its call through `tool_use_id`.